**Handing a link to a Managed Agents session the right way**

The dependable way to give an agent a page to retrieve is to include its address in the text of a `user.message` event. Since October 7, 2026, the `web_fetch` tool in Claude Managed Agents has checked whether a URL already showed up in a qualifying part of the session, and user message text is one such part. If the URL has not appeared anywhere that qualifies, the agent receives the error result `url_not_in_prior_context`.